Two organizations are needed when a company both processes protected health information (PHI) and wants Enterprise Frontier Safeguards (EFS, in beta) on Claude Models on Google Cloud (Anthropic managed). The PHI work lives in its own organization, which can't obtain EFS. The setting that organization turns on is HIPAA readiness, and it depends on a Business Associate Agreement (BAA) with Anthropic. On this platform the BAA by itself is no barrier to EFS, although it excludes EFS on two other platforms.